Two weeks after setup, Anders, an in-house lawyer, realises he answered one question wrongly and has since connected a new tool. Nothing is locked in. The ai-governance-legal plugin from Anthropic's claude-for-legal repository keeps its configuration in a plain text file, `~/.claude/plugins/config/claude-for-legal/ai-governance-legal/CLAUDE.md`, which he can read and edit directly for a quick change. Commands cover the rest:

```
/ai-governance-legal:cold-start-interview --redo
/ai-governance-legal:cold-start-interview --check-integrations
/cold-start-interview --redo <section>
```

The first runs a full re-interview, the second re-checks what is connected, and the third re-interviews one part. According to the cold-start-interview skill, the parts most often adjusted after first setup are the use case registry and red lines, vendor AI review red lines, and the regulatory regimes in scope.